Widening margins after an acquisition is approached through five levers. Prices can be optimized with increases, mix shift and bundling; cost of goods sold can be cut through procurement savings, consolidating suppliers and automating; operating expenses can fall with less overhead, shared services and offshoring; technology spending can fund automation, systems integration and data analytics; and fixed costs can be leveraged as revenue grows, which is called scale leverage. This list of margin expansion levers is in the value-creation-plan skill of Anthropic's anthropics/financial-services repository.